**Checklist: a Cowork task on a Team or Enterprise plan can't run or connect a shell command**

When a Cowork task runs on your computer, its shell commands execute in a virtual machine (VM). Work through these checks when those commands are missing or can't reach a host.

**1. Can the computer run a VM?** Some computers can't. If your organization deploys Claude Desktop with its own model provider, Claude still runs the task on such a machine, only without shell commands. No network setting is involved in that case.

**2. Who owns the setting?** On Team and Enterprise plans, an admin does, and the choice covers the whole organization. It is made in **Organization settings > Capabilities**.

**3. Are you asking for it by the right name?** Instructions written for individual plans use other labels, so translate them before you write to your admin:

- **Use the internet while making files** becomes **Allow network egress**.
- **Which sites to allow** becomes **Domain allowlist**.
- **Add a website** becomes **Additional allowed domains**.

**4. Is egress switched off?** With **Allow network egress** off, the only hosts that shell commands can reach are `anthropic.com` and `claude.com` hosts. An individual plan behaves the same way with **Use the internet while making files** off.

**5. Does the task need packages or GitHub?** Ask for **Domain allowlist** set to **Package managers only**, known as **Standard download sites only** on individual plans. It adds common package registries and `github.com` to the `anthropic.com` and `claude.com` hosts and the entries in **Additional allowed domains**. At this level, `github.com`, `registry.npmjs.org`, `registry.yarnpkg.com` and `crates.io` are download-only.